**How much planning does a Claude Enterprise admin key really need? On other platforms I just adjust permissions as errors show up.**

That habit doesn't carry over. Step one of creating an Enterprise Admin API key in claude.ai is writing down every scope that your program needs, because you can't add a scope to the key later. If you leave one out, any call to an endpoint that needs it comes back as `403 Forbidden`. The error message does help with diagnosis: it names the scopes that the endpoint accepts. Getting the missing scope, though, means creating a new key that includes it, so go through each endpoint that your program calls before you open the creation form.